Two related questions for a Clear Street user are which accounts and entities they can access, and what happened in a given account or legal entity between two dates. Claude can answer both: it lists the accessible accounts and entities as reference data, and it searches activity over a chosen date range. Both abilities come from the Clear Street Studio connector in the Claude marketplace.